# Decision guide: fitting Claude Code contribution metrics into a team's reporting

Anthropic released contribution metrics for Claude Code in public beta on January 29, 2026. The questions below help an engineering lead decide how to use them.

**Do you want to know how Claude Code affects your team's velocity?**
That is the question the feature was built to address. It tracks pull requests (PRs) shipped and code committed with Claude's help.

**Do you already track engineering KPIs (key performance indicators)?**
Keep them. Anthropic designed contribution metrics to complement the KPIs that a team already has. It recommends reading them alongside DORA metrics, sprint velocity or other measures, in order to understand directional changes that come from bringing Claude Code to the team.

**Will you need new reporting infrastructure?**
No external tools or data pipelines are required. The numbers show up in the existing Claude Code analytics dashboard.

**Who can view the results?**
The analytics dashboard is accessible to workspace admins and owners, so those are the roles that can open the metrics there.

**How should you read the "assisted" numbers?**
Contribution data comes from matching Claude Code session activity against GitHub commits and PRs. Anthropic says that it performs this calculation conservatively, and that the assisted category includes only code for which it has high confidence in Claude Code's involvement. Code that falls short of that confidence level is not counted as assisted.